While fixing a bug in her web app, Sofia sees Claude try to save a file in a sibling project, and the write fails. Switching permission modes changes nothing. The message has this form:

```text
<path> is outside <dirs>; the permissions.blockWritesOutsideWorkingDirectories setting blocks writes outside the working directories. Ask the user to add the directory with /add-dir, or to remove that setting and restart Claude Code.
```

The Claude Code setting `permissions.blockWritesOutsideWorkingDirectories` is on. While it is, Claude Code refuses file writes to paths outside the session's working directories in every permission mode. The refusal can also read "Writes outside the working directories are blocked". Sofia never wanted the sibling project modified, so she needs to do nothing. Had she wanted the write, `/add-dir <directory>` would allow it for an existing directory containing the path.